**Column statistics and data quality notes in Text to SQL prompts**

Column statistics and data quality notes are two kinds of extra context that the Claude Cookbook guide "Text to SQL with Claude" (September 23, 2024) suggests adding to prompts, beyond the database schema, to help Claude generate better queries. Column statistics are useful facts about each column, such as the percentage of empty values, the lowest and highest values for number columns, and the most common values for category columns. Data quality notes mention any known issues or special cases affecting specific columns or tables.